While tidying his settings, Ravi switches off automatic continuation after usage limits. His paused multi-agent migration in Claude Code immediately reports failed agents.

The migration is a dynamic workflow, a script that runs many subagents. A run pauses at a claude.ai usage limit only while `autoContinueAtUsageLimit` is on, which is also the setting that lets the session itself wait for a reset. Turning it off mid-wait ends the wait, and the waiting agents fail.

The Desktop Code tab adds a second control: the **Auto-continue when limits reset** checkbox on a session-limit card, checked by default. Unchecking it stops runs in your Code tab sessions from pausing, unless managed settings set `autoContinueAtUsageLimit` to `true`. Pausing needs v2.1.271 or later, or v2.1.319 or later in the Code tab.

Ravi turns the setting back on and asks Claude to relaunch after the reset.